**Amazon Bedrock proxy in the Enterprise Admin Console**

An Amazon Bedrock proxy, in the Enterprise Admin Console, is a server that an admin enters as the **Bedrock base URL** on the **Connection** page and that isn't one of Amazon Bedrock's own endpoints. When the **Credential kind** is **Identity provider sign-in (OIDC)**, developers sign in to the proxy by running `/login` in Claude Code. With that credential kind, they need no AWS credentials.